Drafting a message, setting up a calendar invite and making plans that draw on one's location are three tasks Anthropic named when explaining how Claude works away from a single fixed place. All three appeared in the company's November 20, 2025 article on new features in the Claude apps, where they were given as things Claude does on mobile.